Reddit Ads Optimizer – Automations.app, a plugin in the Claude marketplace, is described by its listing as doing four kinds of work. It audits Reddit Ads. It reviews community and keyword targeting. It drafts transparent Reddit ad creative. It also diagnoses Reddit Pixel, Conversions API, attribution, CPA and budget pacing. The listing states that all of this is carried out with nine read-only skills.